Skills and commands in Claude Code can contain inline shell commands, and a hook can refuse those shell commands at the moment the skill or command loads. The hook event for this purpose arrived in Claude Code 2.1.332 on November 25, 2026, under the name `PreSkillShellCommand`. Anyone who puts the event in a settings file should know that versions 2.1.331 and older respond to that file by opening a dialog at start-up.